**Q: Mismatch confirmed between our SCIM and SSO emails for Claude. What exactly do I change in Entra?**

Edit the mapping in the SCIM provisioning app, not the SSO/OIDC app. For Claude Enterprise plans and Console organizations using SCIM with Microsoft Entra ID:

1. Open Entra Admin Center → Enterprise applications and find the Claude SCIM app, the one with a Provisioning section.
2. Click Provisioning → Edit provisioning → Attribute mappings.
3. Click the row whose SCIM attribute is `emails[type eq "work"].value`.
4. Set Source attribute to whatever single sign-on (SSO) sends, typically `mail`.
5. Check the `userName` mapping too, and update it if needed.
6. Click "Save."

Afterward, click Restart provisioning on the Provisioning overview page, because an incremental sync won't update the emails.